**What to copy from the thread when a federated connection fails**

When a request through a federated connection fails in Claude Tag, Claude reports an error in the thread, such as `injection failed` with HTTP 502 after Google Cloud refuses a token exchange or an authorization server rejects the grant. If troubleshooting doesn't resolve it, pass that message on to your Anthropic account team. A federated agent access report should hold the error text Claude reported, its HTTP status, and the name of the connection if the error displays it. Tokens stay out of the report.